**The `vault_id` path parameter of Archive a Vault**

`vault_id` is the only path parameter of the Claude API's beta Archive a Vault endpoint. Its type is string, and its value is the unique identifier of the vault to archive. A vault is an object that stores credentials for agents to use during sessions. The parameter sits between `/v1/vaults/` and `/archive` in the URL:

```
POST /v1/vaults/{vault_id}/archive
```